# JWT Authentication in the Zoom Cobrowse SDK

Anthropic's knowledge-work-plugins GitHub repository includes a partner-built Zoom plugin, a Claude plugin for planning, building and debugging Zoom integrations. Its Cobrowse SDK authorization reference explains how participants in a Cobrowse session authenticate. Each participant needs a JWT (JSON Web Token), a signed token made up of a header and a payload of claims. Customers and agents both require one, and the tokens are generated server-side.

## The header

A Cobrowse token declares HS256 as its signing algorithm:

```json
{
  "alg": "HS256",
  "typ": "JWT"
}
```

## The payload

Six claims make up the payload. Three are strings and three are numbers.

| Claim | Type | Meaning |
|---|---|---|
| `user_id` | string | Unique user identifier |
| `app_key` | string | Your SDK Key |
| `role_type` | number | 1 = customer, 2 = agent |
| `user_name` | string | Display name |
| `iat` | number | Issued-at timestamp |
| `exp` | number | Expiration timestamp |

Two of these claims describe the person: `user_id` identifies them uniquely, and `user_name` supplies a display name. Another two describe time, with `iat` recording when the token was issued and `exp` recording when it expires. The SDK Key travels in `app_key`.

## The two roles

The remaining claim, `role_type`, says which side of the session the token holder is on. The Cobrowse SDK defines two roles. A Customer, value 1, is the user sharing their browser. An Agent, value 2, is the member of support staff viewing the session. Since the claim has the number type, the values appear as `1` and `2` without quotation marks.